Priya is editing a nonprofit's annual report as a doc in Claude. The board chair only needs to read it and save a PDF, the treasurer wants to leave notes, and a co-writer must change the text. Until now she has emailed separate copies.

One shared Claude artifact handles all three through its access levels:

- **Viewer** can open the artifact and read its comments. Viewers can also export most shared docs as Word, PDF, Markdown, HTML, or plain text, and that includes people invited from outside your organization.
- **Commenter** has everything in Viewer, plus adding comments and downloading any files the artifact offers.
- **Editor** has everything in Commenter, plus making changes.

Priya gives the chair Viewer, the treasurer Commenter, and her co-writer Editor.